`system_prompt` is the single field for configuring the system prompt in the Claude Agent SDK for Python. Version 0.1.0 created it by merging two earlier fields, `custom_system_prompt` and `append_system_prompt`, with simpler configuration as the goal. The merge was listed among that release's breaking changes, so applications written for earlier versions that set either of the two old fields had to move to `system_prompt` when upgrading.